**We're moving an agent that runs slow CI jobs from the Claude API to Claude Platform on AWS. Which models keep async tool support?**

Eleven of them. For async tools on the Messages API, where your application answers a slow call with a `"running"` status and sends the outcome later, Claude Platform on AWS supports Claude Fable 5.2, 5.1, and 5; Claude Opus 5.6, 5.5, 5, and 4.8; Claude Sonnet 5.6, 5.5, and 5; and Claude Haiku 5.5.

Compared with the Claude API, the gap is the Mythos family. Claude Mythos 5.2, Claude Mythos 5.1, and Claude Mythos 5 support async tools on the Claude API, but no Mythos model is listed for Claude Platform on AWS. An agent built on a Mythos model needs a different model after the move.